An enterprise architect must hand the CIO a list of everything required before the company's first agent goes live, and he doesn't want to miss an item.

Anthropic's article "Don't let infrastructure slow down your agent build" names seven pieces of infrastructure in its production-ready stack, on which both the agent and its evals depend:

1. Backend access and capacity
2. A test case schema and data intake
3. An MCP gateway
4. An agent runtime
5. An observability platform
6. An evaluation harness
7. An agent release CI/CD pipeline

The MCP gateway is the agent's one governed way to reach systems, and the release pipeline tests new agent versions before promoting them. Security, governance and compliance requirements also apply. The article doesn't cover them in depth, because most enterprises settle them when they first adopt Claude, not when they build a particular agent.